**Q: I'm new to education technology. What makes moderating an AI tool for schoolkids hard, according to the people at MagicSchool who do it?**

Chris Rohlfs, Staff Data Scientist for AI Trust, Safety, and Quality at the K-12 AI platform MagicSchool, pointed to how students behave. In a conversation with Anthropic, he said one of the challenges is that "K-12 students naturally explore and push boundaries." Because of that, Rohlfs said, the AI that MagicSchool provides to the classroom needs to be robust, and it needs to adhere to strict guidelines that MagicSchool itself sets. Those guidelines cover three areas: safety, fairness, and educational value.